For a quarterly review, engineering manager Tom wants to know whether his developers start Claude Code cloud sessions from the web, their phones, the desktop app or the terminal. A survey got few replies.

His team uses a Claude Code self-hosted environment (public beta, Team and Enterprise plans), where a runner process on each host executes the sessions. The runner's Prometheus counter `claude_code_self_hosted_runner_sessions_started_total{client_platform}` counts the session child processes spawned over that runner's lifetime. There is one series per session origin, such as `web_claude_ai`, `ios`, `android`, `desktop_app`, or `claude_code_cli`. When the server sent no origin, the label reads `unknown`.

The `client_platform` label gives Tom his breakdown. Because the count is split across series, the fleet total needs `sum()`:

```
sum(claude_code_self_hosted_runner_sessions_started_total)
```